A team that runs Claude through Microsoft Foundry, Claude Platform on AWS, Amazon Bedrock (bedrock-runtime included), Claude Models on Google Cloud (Anthropic managed or Google managed), or the Claude API itself can get answers that point to supporting passages in supplied documents. The capability is the citations feature, which is stable on all of those platforms. Any active Claude model supports it, so choosing among active models does not remove access.